**Requesting or skipping a plan in Claude Science**

The plan that Claude can show before work in Claude Science is partly under your control. Ask Claude for a plan first, and you can look it over before any work begins. You can also tell Claude to skip the plan. Without either request, Claude may offer a plan on its own ahead of long work or when a decision is yours. Claude Science is the set of plugins and interactive viewers that Claude uses to analyze data by writing and running code.